**I tweaked a file that shipped with the old release**

*Question:* Months ago I hand-edited `docker-compose.yml` from the self-hosted Claude Managed Agents archive, and I also wrote a Compose file of my own. How do I carry both through an upgrade?

*Answer:* Treat them differently. A file that you added to the old Compose directory gets copied to the new one. Since yours is a Compose file, check that its relative paths still work from the new location. A file that came from the old archive and that you later edited should not be copied, because the old version would discard the new release's changes. Open the new release's `docker-compose.yml` and repeat your edits there. The settings files `.env` and `compose.config.yaml` are handled separately: the extraction step copies those two over.